**Q: First time using the clinical-trial-protocol-skill. What will I see when it starts?**

The first thing is a welcome message with a mode selection. The clinical-trial-protocol-skill, from the GitHub repository anthropics/life-sciences, tells Claude to display that message when the skill is invoked and then wait for your choice among three options. Option 1 is Research Only, which runs Steps 0-1 and produces a research summary. Option 2 is Full Protocol, which runs Steps 0-5 to generate a clinical trial protocol. Option 3 is Exit. The skill has Claude execute the workflow that matches the mode you selected.